**Self-hosted Agent Proxy checks after the key is placed**

Claude Code's self-hosted Agent Proxy gets three checks once its key is in place in a Kubernetes pod:

* Read the license and beta notices, which appear in the log of the pod's first start.
* Run the proxy's health checks.
* Run the listener checks from the procedure for starting and checking the proxy.

One setup task remains after those checks, which is pointing your runners at the proxy.